Every row in a Ruby importer for a language-tutoring app shows `nil` where the project should be. The developer suspects that none of the company's Claude usage is tied to projects and starts drafting a manual mapping table.

The likelier explanation lies in the request. In the Usage and Cost Analytics API's reports by project, a beta feature using the header `analytics-usage-cost-2026-08-24`, the `claude_project_id` field is `null` on all rows unless the request groups by it. Adding that grouping is the fix.

How the empty value looks depends on the SDK: `nil` in Ruby, `None` in Python, `Optional.empty()` in Java and an empty string `""` in Go. The field name varies as well: `claudeProjectId` in Java, `claudeProjectID` in PHP, and `ClaudeProjectID` in both C# and Go.